To avoid editing firewall rules when Anthropic adds a relay hostname for Claude Enterprise MCP tunnels, cover the tunnel client with one wildcard entry in place of its two hostnames, `elm.relay.anthropic.com` and `maple.relay.anthropic.com`. A network that sticks to exact hostnames should allow the ones the deployment uses, and Anthropic provides notice ahead of any addition. The wildcard entry is `*.relay.anthropic.com`.